**I just became an admin on our Claude Enterprise account and saw something called "smart reports." What does it actually tell me?**

Smart reports are a Claude Enterprise feature that analyzes how one of your teams uses Claude. A report covers four things: the work the team is getting done with Claude, what that work costs at list price, the places where sessions run into friction, and the patterns that repeat often enough to be worth packaging as shared skills. Read the cost figures with the list-price basis in mind. The reports exist to help you understand adoption and plan your investment in Claude, and they should not be used to evaluate individual performance or make employment decisions.